The AfterShip Post-Purchase plugin for Claude covers returns as well as shipments. With AfterShip data connected, a user can chat with Claude to review return and RMA (return merchandise authorization) details. The listing in the Claude marketplace names four kinds of detail that this review includes: refund progress, shipping status, returned items, and outcomes.